An engineer inherits an old grading bot that lets Claude request terminal commands against student submissions. Its code declares the tool type `bash_20241022` and sends an extra header, and he wonders whether both can be carried over to a newer model.

They cannot. That string is the earlier version of the bash tool, through which Claude asks an application to run shell commands. `bash_20241022` is compatible with a single model, the October 2024 Claude Sonnet 3.5, which has been retired. Requests with it had to carry the header `anthropic-beta: computer-use-2024-10-22`, and the SDK offers that version solely under its beta namespace.

The fix is to switch to `bash_20250124`, which every current Claude model accepts and which needs no beta header. In the Python SDK, the argument to `client.messages.create` becomes:

```python
tools=[{"type": "bash_20250124", "name": "bash"}]
```